**Can I route Compliance API downloads by ID prefix?**

*My downloader sends `claude_file_` IDs to the uploaded-file endpoint and `claude_gen_file_` IDs to the generated-file one. Good enough?*

No. For downloading content or getting metadata in the Claude Enterprise Compliance API, treat IDs as opaque strings and pick the endpoint by where the ID came from. A chat message's `generated_files` array, which lists files the assistant created through tool use, can hold either prefix (entries trimmed here):

```json
"generated_files": [
  {"id": "claude_gen_file_01TbR8wAcCeFhJkLnPqStUvX", "filename": "requirements_summary.csv"},
  {"id": "claude_file_01Qm7RzKdTgWnYbVx3HcLpE5", "filename": "requirements_tracker.xlsx"}
]
```

Both go to the content endpoint for `generated_files`, so record the originating array with each ID. The prefix matters in one case only: deleting files that Claude gave a user.